New workstations at an architecture studio are prepared by Claude, which clicks through software installers. The IT lead wants to approve every license agreement personally, so the tool shows a review prompt once each turn's actions have run. By then the terms are already accepted.

The check comes too late for the computer use tool (`computer_toolset_20260801`) on the Claude API. A model such as `claude-opus-5-6` can return a batch action, several `tool_use` blocks in one response, and a batch can finish a multistep action within that turn: tick the agreement box, press Install, take a screenshot.

Human confirmation therefore belongs inside the loop over blocks, before each one runs. The application examines a block's `name` and `input`, asks the lead if the step is consequential, and only then executes it. Agreeing to terms of service, accepting cookies and completing financial transactions are tasks for which human confirmation is advised.